The last item on Daniel's roadmap merged months ago, yet his Model Context Protocol (MCP) Working Group (WG) still appears active. He leads it and considers simply letting the meetings lapse.

SEP-2149, the MCP Group Governance and Charter Template (Final, created 2025-01-15), provides a retirement process. A WG Lead or a Core Maintainer proposes retirement and gives a rationale. Approval must come from a Core Maintainer or Lead Maintainer, so Daniel cannot close the group on his own authority. Working Groups are also retired when they have completed all planned deliverables, which is his case, or when they have had no active work for a sustained period. He should write up the proposal, cite the finished deliverables as the reason and seek approval. The SEP stands as a record of the design at acceptance, without subsequent changes.